Having heard about an early-access Claude model, the lead of a static-analysis tool for C++ codebases scans the Agent Platform model IDs and wonders how to switch it on in the team's Google Cloud project.

The model is Claude Mythos Preview, and it is a research preview. Claude Models on Google Cloud (Google managed) offers it to invited customers, so access depends on an invitation. Project Glasswing, at https://anthropic.com/glasswing, is where to find more information.

Claude Mythos Preview should not be confused with the numbered Mythos releases. Claude Mythos 5.2 (`claude-mythos-5-2`), Claude Mythos 5.1 (`claude-mythos-5-1`) and Claude Mythos 5 (`claude-mythos-5`) are listed separately, each with limited availability. For invited customers, Claude Mythos Preview has a 1M-token context window on this platform. A team without an invitation can build on another listed model, for example Claude Opus 5.5 (`claude-opus-5-5`).